A senior engineer hears that a cloud coding agent started by a teammate may be heading in the wrong direction, and the teammate is out at lunch. She wants to look in and correct it. Her operations colleague has a separate question: whose machines does all this run on?

Warp's Oz, a cloud agent orchestration platform described in Anthropic's Warp case study, addresses both. Teammates can jump into an active session to see what an agent is doing and steer it, provided they have the right permissions. If the senior engineer has them, she can join the session and redirect the agent. On hosting, customers have three options: self-host the platform, run it on Warp's infrastructure, or mix both.